A code review pipeline follows fixed steps: receive a PR, run checks, synthesize results. A security operations system cannot predict which alerts will arrive or what investigation paths they will require. Anthropic's April 2026 post on multi-agent coordination uses this contrast in predictability to guide a choice: known sequences go to orchestrator-subagent, while event-dependent, variable workflows go to a publish/subscribe layer. When a lead agent keeps gathering conditional logic for a widening range of cases, routing becomes explicit and extensible under a message bus.